The Claude Team plan for scientists gives verified research groups promotional pricing for 12 months from sign-up, with Standard seats free and Premium seats at $15 per month. After those 12 months, seats renew at the then-current price for this plan. Anthropic says that it will notify admins before the renewal happens.